**Consistent, current, and traceable numbers in Claude Data**

Claude Data is Anthropic's product for working with company data in Claude, generally available since November 10, 2026, and formerly called Claude Dashboards. Several of its features govern how metrics are defined, shared, presented, and maintained.

Definition comes first. Certified queries, a feature in beta, let a company's data team certify the queries that everyone should use as the definitions of metrics. The purpose is to keep teams from building or working on dashboards whose data conflicts. A chart built on these metrics carries a "certified" badge.

Live sharing, also in beta, handles distribution. Colleagues who open a shared dashboard see up-to-date numbers even when they lack access to the connectors that keep the data current. The access is bounded: viewers see the results of queries that the sharer has approved, and they can't run other queries with the sharer's access.

For presentation, a user can work with Claude to draft data stories or narrated videos from metrics. These are drafts for the user to review before sharing. Claude Data also supports design systems, so the output can match a team's look and feel.

Maintenance rests on two further features. Dashboards support caching, which makes loading faster than the earlier behavior, in which every dashboard reloaded on every load. Refresh cadences are set on a per-dashboard basis. Tracked changes record who made edits and allow a rollback to a specific version.